**Finding the current status after an EFS webhook**

A webhook handler for Enterprise Frontier Safeguards (EFS) on Claude Platform learns which customer to check but not what the status is. Consider this payload:

```json
{
  "type": "event",
  "id": "whe_8c1d3e7a2f9b4d6e0a5c7f1b3d9e2a4c",
  "created_at": "2026-11-20T17:02:41Z",
  "data": {
    "type": "user_profile.program_status_updated",
    "user_profile_id": "uprof_011CZkZCu8hGbp5mYRQgUmz9",
    "id": "uprof_011CZkZCu8hGbp5mYRQgUmz9",
    "organization_id": "org_011CZkZBj9RsYd3wNcHvKq6t"
  }
}
```

The `whe_` value identifies the event, the `org_` value the organization, and the `uprof_` value the customer's user profile. To get the status, the handler takes `data.user_profile_id`, calls `GET /v1/user_profiles/{id}`, and reads `programs.efs`. Status is absent from `user_profile.program_status_updated` events themselves.